Mei notices latency climbing on her game studio's login service and types a warning into the team's everyday alerts channel. No outage room exists yet, and she wonders whether @Claude can dig in right there.

It can. The `incident-investigate` skill of Anthropic's claude-tag-oncall plugin triages and investigates, reports findings a human can check, and fixes the problem where possible. It runs mainly in incident channels, the short-lived rooms opened per incident. It also works in the monitoring channel, in the thread of whatever raised the issue, when an alert lands or someone asks there. An alert counts whether a bot posted it or a person typed it, so Mei's message qualifies.

The plugin's suggested rollout has her run the query or link each finding includes and let Claude carry out the fixes she confirms.